Comparing one period with another, or checking spend, pacing, click-through rate (CTR), return on ad spend (ROAS) and cost per acquisition (CPA) on Meta and TikTok, is read-only work in the Adspirer Social Ads plugin for Claude. Attribution and tracking checks accompany the analysis. The skill responsible for it is `adspirer-social-ads-performance`.